**In Java I call `client.messages().create(...)` for Claude, so PHP must be `$client->messages()->create(...)`, right?**

Drop the first pair of parentheses. In the Anthropic PHP SDK, `messages` is a property of the client, so the call is `$client->messages->create(...)`. The client itself is `new Client()`, and the request values go in as named arguments:

```php
<?php
require 'vendor/autoload.php';

use Anthropic\Client;
use Anthropic\Messages\Model;

$client = new Client();

$message = $client->messages->create(
    model: Model::CLAUDE_OPUS_5_6,
    maxTokens: 1000,
    messages: [
        ['role' => 'user', 'content' => 'How do heat pumps work?'],
    ],
);
```

`model:` selects Claude Opus 5.6 through a constant, `maxTokens:` is spelled in camel case, and `messages:` takes an array whose entries have the keys `'role'` and `'content'`.